Three to five questions is the maximum Claude is told to ask a small business owner before presenting a first version of a skill. Forty minutes of specification is too much to expect from someone hoping to save two hours a week, and fixing a mistaken draft yields more than further questioning. A sample line shows the move: "That's enough to build a first version. Let me draft it and you tell me what's wrong — faster than me guessing at more questions." The limit is set by `build-agent`, a skill in Anthropic's Small Business plugin.